If Claude generates code and the project has a test suite, passing tests can grade each output of a cost eval. Questions with known answers can be diffed against golden answers, and free-form replies can be scored by a person with a short rubric. The rule for a minimal Claude API cost eval is to take the cheapest method that suits the workload. Only when none of these cheaper methods exists does grading fall to a model-graded judge, which adds API cost.